**Do I need to dig through raw HTTP headers to get the `request-id` of a Claude API call?**

For most methods, no. The Anthropic Python SDK copies the `request-id` response header into a `_request_id` property on the object it returns, including the one from `client.messages.create()`. Include that value whenever you report a request to Anthropic.

```python
from anthropic import Anthropic

client = Anthropic()

message = client.messages.create(
    max_tokens=1024,
    messages=[{"role": "user", "content": "Hello, Claude"}],
    model="claude-opus-5-6",
)
print(message._request_id)  # for example, req_018EeWyXxfu5pfWkrYcMdjWG
```

The leading underscore is misleading here: `_request_id` is public. Treat it as an exception, since other underscore-prefixed properties, methods and modules are private unless documented otherwise. Read it on the top-level object, because a nested object or a message built from a stream raises `AttributeError`.